# Porting guide: from hand-written HTTP calls to an SDK for WIF administration

Scripts that manage Workload Identity Federation (WIF) service accounts, federation issuers and federation rules on Claude Platform often begin as raw requests under `https://api.anthropic.com/v1/organizations/`. Three things deserve attention in a move to an Anthropic SDK or the `ant` CLI.

## The credential stays an OAuth token

WIF endpoints refuse Admin API keys, including on read requests. The SDKs and the CLI send an `org:admin` OAuth token from `ANTHROPIC_AUTH_TOKEN`. Unset `ANTHROPIC_API_KEY` first, because they use the key and not the token while that variable is set.

## The cursor loop can go

A raw script sets `limit` (1 to 100, default 20), reads `next_page` from each response and sends it back as the `page` query parameter. The CLI fetches further pages on demand, and so does each SDK through its own iteration form:

| Language | Form |
| --- | --- |
| C# | `Paginate()` |
| Go | `ListAutoPaging()` |
| Java | `autoPager()` |
| PHP | `pagingEachItem()` |
| Python | `for` |
| Ruby | `auto_paging_each` |
| Rust | `auto_pager()` |
| TypeScript | `for await` |

## Check what each rule request did

Sort the old script's single-rule requests by purpose before translating them:

- `GET /v1/organizations/federation_rules/{rule_id}` reads a rule, and `POST` on the same path updates it.
- `GET` and `POST` on `/v1/organizations/federation_rules/{rule_id}/workspaces` manage the workspaces where the rule can mint tokens.
- `DELETE /v1/organizations/federation_rules/{rule_id}/workspaces/{workspace_id}` removes one workspace.

Any paging logic around the rule-workspaces list can simply be dropped. That list is not paginated and returns the full set in one response.